An extra keyword added through Pydantic's `json_schema_extra` or Zod's `.meta()` is treated differently depending on how the schema reaches Claude structured outputs. In a raw schema or a strict tool (`strict: true`) it stays in place, where most keywords outside JSON Schema cause a 400 error, so it has to be deleted by the developer. It is relocated into `description` when the schema passes through the JSON outputs helpers of the Python or TypeScript SDK. Claude 5.5 and earlier models follow different schema rules in some cases.